A travel-planning app retries refused requests on a second Claude model, passing along the refusal's token to get credit for cached input. One day the Claude API answers with this 400:

```text
fallback_credit_token: request body (including render-shaping fields such as tool_choice/thinking) does not match the original refused request
```

The message comes from fallback credit, a beta enabled with `fallback-credit-2026-07-01`, and it has two possible causes.

The app may have appended the partial response as an assistant message that doesn't match or isn't accepted. In that case, resend the request without the assistant message and keep the token.

Otherwise a field, a message or a beta differs from the refused request. If the app changed `tool_choice` or edited a message, for example, it can restore the original value or retry without the token.